To find out which granular OAuth scope goes with a given Zoom API endpoint, such as one in Zoom Calendar, Zoom Clips or Zoom Commerce, a developer needs an endpoint-to-scope mapping. Zoom publishes that information in its developer docs at developers.zoom.us/docs/integrations/oauth-scopes-granular/. A version drawn from that page ships with the Zoom plugin for Claude, found in the `partner-built/zoom-plugin` directory of Anthropic's knowledge-work-plugins repository on GitHub, where it is the OAuth skill reference named `granular-scopes.md`.